Developers who look for a `run_one()` call on the SDK worker for self-hosted Claude Managed Agents environments will not find one. Taking an item from Anthropic's work queue happens either in the always-on `EnvironmentWorker.run()` loop or in the mid-level poller. Servicing exactly one item after it has been claimed, without any polling, belongs to `.handle_item()`, whose name appears as `.handleItem()` or `.HandleItem()` depending on the SDK.